**Q: My machine still runs Python 3.8. I figure that's enough for the Claude Skills Cookbook, as long as I have an API key and Jupyter?**

Yes, that matches the stated prerequisites. Anthropic's Claude Skills Cookbook, located in the `skills/` folder of the anthropics/claude-cookbooks GitHub repository, lists three requirements. You need Python 3.8 or higher, so 3.8 is the minimum version it names. You need an Anthropic API key, which you can get at https://console.anthropic.com/. And you need either Jupyter Notebook or JupyterLab, since the cookbook's lessons on Claude's Skills feature are delivered as three Jupyter notebooks. Either of the two Jupyter tools satisfies the third requirement.